**We're replacing an old ML ticket classifier with Claude. What should the wrapper around the API call look like?**

Since you already have an automation built on traditional ML, give the new function that automation's signature. For teams with no existing classifier, the default shape is a function that accepts the ticket text as a string, sends a classification prompt to the Claude API, and returns two values: a one-sentence summary and the intent label used for routing. In Python, calling it looks like this:

```python
summary, intent = classify_support_request(ticket_contents)
```

Anthropic's ticket routing example names the function `classifySupportRequest()` in TypeScript, Go, Java and PHP, and `ClassifySupportRequest()` in C#. The argument is `ticketContents` in TypeScript, C#, Go and Java, and `$ticketContents` in PHP.